Kwame's first attempt at a contract review prompt was "tell me what's risky in this agreement." He now wants something that reflects his company's positions, gives him usable wording and doesn't spend paragraphs on boilerplate.

An effective contract review prompt in Claude Cowork does three things. First, it compares against the team's own baseline: green, yellow and red measure deviation from the contract playbook, not from a textbook. Second, it asks for both the fix and the reasoning, which means paste-ready redline language plus a rationale that holds up with counsel. Third, it saves detail for the problems, keeping standard clauses to one line so the depth goes where the risk is.

Kwame rewrites his request to name the playbook, ask for a color per clause, and require a redline and rationale only for yellow and red.